A student contributing to the Model Context Protocol (MCP) has a quick question about how project decisions are made. She searches for a drop-in hour with the MCP Governance Working Group, finds none, and starts writing a GitHub Discussion in the specification repository instead.

That is the wrong venue, because Discussions in the specification repository are reserved for meeting notes. The group's own category there, `Meeting Notes - Governance WG`, is to be created during charter setup and is meant for notes, not questions.

Her search came up empty because the Governance Working Group does not run office hours. Open Q&A happens in two other places: the `#governance-wg` Discord channel and the project-wide Core Maintainer office hours. She can post her question in the channel or bring it to those office hours.